**I work at an NGO and our AI conversations are all about our own workflows. Does Prosper Global think about it the same way?**

Not entirely. Nayid Orozco, who runs the Claude deployment at the humanitarian organization Prosper Global, told Anthropic that much of the humanitarian sector concentrates on its own use of AI, which matches what you describe. Prosper Global puts its emphasis elsewhere. In Orozco's words, "We think the bigger prize is improving the performance of local and hyper-local actors, because that is where impact is actually made." Prosper Global does use Claude internally, most heavily in its Community Accountability team and its monitoring, evaluation, and learning team. Orozco's point was that the larger gain lies in how well local and hyper-local actors perform.